Reviewing a repository that mixes languages is possible within one Claude Managed Agents (beta) session. A `.js` or `.ts` front end, a `.go` service, a `.rs` library and `.py` scripts can all be mounted in the sandbox for the agent to read, up to 500 files for each session. JavaScript, TypeScript, Go, Rust and Python are the named languages, with others also covered, and together they form the supported type called source code.